**Submission template for a new Agent Skill on Claude Platform**

An enterprise can ask authors to fill in this form when they propose an Agent Skill (a `SKILL.md` file and its bundled files). The form exists because evaluation should be required before any production deployment: a Skill that triggers incorrectly, conflicts with other Skills, or instructs poorly can degrade the agent.

```markdown
### Author and review
- Author:
- Reviewer (someone other than the author):
- [ ] Skill authoring best practices followed
- [ ] Security review done with the review checklist

### Evaluation suite (3–5 representative queries)
- Should trigger:
- Should not trigger:
- Ambiguous edge case:
- Models tested (Haiku / Sonnet / Opus, as our organization uses them):

### Test runs
- [ ] Skill alone
- [ ] Skill alongside existing Skills
- [ ] No regressions across the active Skill set

### Approval gates
- [ ] Triggering accuracy
- [ ] Isolation behavior
- [ ] Coexistence
- [ ] Instruction following
- [ ] Output quality
```

**Notes for reviewers**

The reviewer field enforces separation of duties. Both the security review and the evaluation suite must be in place before approval.

The models line matters because a Skill's effectiveness varies by model. Results from Opus alone are incomplete if the organization also runs Haiku or Sonnet.

Two test runs are listed since they answer different questions. The solo run shows whether the Skill works by itself, and the combined run is the coexistence test. Production approval waits until triggering accuracy, output quality, and the absence of regressions have all been verified.

Two gates are easy to confuse. Isolation behavior asks whether the Skill works correctly on its own, and a reference to a file that its directory doesn't contain fails it. Instruction following asks whether Claude carries out the Skill's instructions accurately, and skipped validation steps or use of the wrong libraries fail it.